A prompt that expects only "yes" or "no" can still come back from the Claude API with no text at all. Many Claude models think by default, and that thinking uses up the response's token allowance, possibly all of it. The allowance is `max_tokens`, and it should leave space for thinking however short the expected answer is. Raising it adds no charge of its own, since only generated tokens are billed. Lower effort is what usually reduces the number generated.